**Hourly model breakdown for a single project**

*Project plus model plus hourly buckets is rejected by the Usage and Cost Analytics API. I only want one project, though. Any workaround?*

Filter to the project and leave it out of the grouping:

```
claude_project_ids[]=claude_proj_...&group_by[]=model&time_bucket_width=1h
```

The limits that rejected your request belong to grouping by project or project tag (beta, header `analytics-usage-cost-2026-08-24`). They take effect once `group_by[]` contains the project, a project tag, or both. A request that merely filters, with `claude_project_ids[]` or with a tag filter like `tags[claude_project][cost_code][]=CC-4410`, isn't held to them. If you choose the tag filter, be aware that its key and value travel in the URL, so both can appear in request logs.